**If I don't turn on cache diagnostics, how would I even notice a prompt cache miss?**

You would have one clue: `usage.cache_read_input_tokens` in the Claude API response falls to zero. That number shows you that nothing was read from the prompt cache, but it carries no information about the cause. It cannot tell you whether the model, the system prompt, a tool or an earlier message changed between requests. Cache diagnostics exists to fill that gap. When you include the `diagnostics` object in your requests and pass the previous response's `id` as `previous_message_id`, the API compares the two requests and describes the first point where they diverged.